**`169.254.169.254` and the browser toolset**

`169.254.169.254` is the cloud metadata address, one of the link-local addresses a browser driven by Claude can land on through a clicked link or a redirect. Private network ranges and loopback (`localhost`, `127.0.0.1`) are reachable the same way. Setting a URL policy in the beta browser toolset (Python and TypeScript SDKs) doesn't close these paths, as it checks only `navigate` URLs. Egress rules on the container can block link-local and private addresses. Loopback is out of reach for rules enforced outside the container.